# The Commit Commands Plugin for Claude Code

The Commit Commands Plugin is a Claude Code plugin kept in Anthropic's `claude-plugins-official` repository on GitHub, in the folder `plugins/commit-commands`. It automates common git operations. Where a developer would otherwise run several git commands in sequence, the plugin offers a single slash command, and its stated aim is to reduce context switching and manual command execution.

The plugin has three commands. `/commit` records changes in a commit, `/commit-push-pr` carries them through to a pull request, and `/clean_gone` removes local branches that were deleted from the remote.

## Availability and prerequisites

According to the plugin's README, the plugin is included in the Claude Code repository and its commands are automatically available when using Claude Code. The working environment has to meet some conditions. Git must be installed and configured, and the project must be a git repository with a remote. `/commit-push-pr` adds two conditions of its own: the GitHub CLI (`gh`) must be installed and authenticated, and the repository must have a remote named `origin`.

## One command in place of several

The `/commit` command shows how the approach works. It is typed with nothing after it:

```bash
/commit
```

Six steps follow. Claude analyzes the current git status and then reviews the changes, both staged and unstaged. It examines recent commit messages so that the new one matches the repository's style, and it drafts an appropriate message. Finally it stages the relevant files and creates the commit. The developer does not have to write the message, because it is generated automatically from the changes.